**Reconciling Analytics API numbers with the Analytics page**

When figures from the Claude for Government Analytics API (beta) disagree with the Analytics page, three differences are worth checking. On seat tiers, the API adds Anthropic-managed and self-managed usage together, and most page totals display one kind at a time. On cached input, `total_tokens` includes prompt cache reads and writes, which most of the page's input token figures omit, like `uncached_input_tokens`. On time, those page totals use the browser's time zone and contain the latest usage. The one place whose totals match the API over the same UTC days is the **Breakdown** tab.